**Code review: a Python mirror of Claude Code configuration**

Giorgos's script keeps a local picture of Claude Code settings from the Compliance API feed (GET `/v1/compliance/activities`). The arguments `kind`, `key` and `values` are his own, parsed from each activity upstream.

```python
def apply(state, kind, key, values):
    if kind == "ccr_agent_proxy_rule_updated":
        state.rule_hosts[key].update(values)
    elif kind == "ccr_role_channel_assignment_updated":
        state.role_channels[key].update(values)
    elif kind == "ccr_agent_updated":
        state.edited_agents.add(key)
    elif kind == "ccr_session_tags_updated":
        state.retagged.add(key)
```

**Rule hosts.** An agent proxy rule decides what happens to matching outbound requests from a session. Its update replaces everything that the rule matches and does, so the host name patterns in the event are the complete new set. Merging keeps stale patterns, so assign `set(values)` instead. Handle `ccr_agent_proxy_rule_created` and `ccr_agent_proxy_rule_deleted` as well.

**Role channels.** The same bug appears here. This event means that an org owner or admin set or replaced the Slack channels that an RBAC role's holders may configure through the delegated Claude-in-Slack channel-manage surface. Overwrite the list. Add a branch for `ccr_role_channel_assignment_deleted` that empties it, since the role then grants zero channels.

**Agent edits.** The type does record configuration changes, but one case deserves its own branch. When `updated_fields` is `["is_virtual"]` alone, an auto-provisioned agent was promoted to a configured one. Binding an agent proxy profile to the agent can cause that, as can an update request targeting it.

**Tags.** This branch sees sessions only. Tags on a routine (a scheduled task in the apps) arrive as `ccr_routine_tags_updated`. Both types cover values that were set, changed or removed. If the mirror should also track the sessions themselves, add `ccr_session_created`, `ccr_session_deleted` and `ccr_session_updated`, the last of which covers settings.